**Two complaints about my Claude compaction loop: the chat pauses while the summary is generated, and the newest exchanges lose their exact wording. Do I have to choose which one to fix?**

You can fix both, because the two relevant variants of on-demand compaction (beta, header `compact-2026-09-04`) can be combined. On-demand compaction is the feature where your app sends the `compaction` parameter and gets a summary block that replaces earlier messages.

- **Compaction that keeps recent turns** leaves the last turns word for word, which addresses the lost wording.
- **Compaction in the background** lets the conversation continue while the summary is written, which addresses the pause.

If your app sends thinking blocks back to Claude and you adopt either variant, or both, the guidance on compaction and preserved thinking applies to you too.